**From watermarks to translated text on Zoom web video**

Putting a logo, watermark or text on video, smoothing skin or correcting color, adding AR glasses, hats or masks, marking faces with bounding boxes or landmarks, and translating in real time through OCR plus an overlay all involve changing frames before they are transmitted. The partner-built Zoom plugin in anthropics/knowledge-work-plugins lists these five kinds of work as use cases for one Zoom Video SDK for Web class, `VideoProcessor`.